**Q: Someone told me to run `/heapdump` in Claude Code, but I scrolled through the whole slash menu and it isn't there. Was it removed?**

No. `/heapdump` is one of a few commands that Claude Code deliberately keeps out of the `/` menu even though they're available. Browsing the list won't reveal it. Type the complete name at the start of your message:

```
/heapdump
```

Once the full name is typed, Claude Code lists the command, and submitting it runs it.

Hidden commands differ from unavailable ones. Most unavailable commands are also missing from the menu, but submitting one gives you "Unknown command" or a message stating why you can't use it.